Which event arrived, when it was logged, and which account and user it concerned are the four pieces of information the partner-built Zoom plugin suggests recording for each Zoom Team Chat webhook. The event name goes into a `[Webhook]` prefixed log line, the time comes from `new Date().toISOString()`, and the identifiers come from `payload.accountId` and `payload.userId`. The plugin's webhook guide, in Anthropic's knowledge-work-plugins repository, presents this under the heading "Log Webhook Activity".